**Questions about numbers in clinical-note-extract**

The answers below describe Step 2 (Extract) of the clinical-note-extract skill in Anthropic's anthropics/healthcare repository, which pulls schema-defined values out of clinical notes.

*If a note gives a temperature in Fahrenheit, is it converted to Celsius?*
No. An entry's `value` is what the note states: a number is parsed, a date keeps its stated precision, and a string is trimmed. The skill tells Claude not to convert units or extrapolate precision. Its default bounds cover both scales, 30 to 45 °C and 86 to 113 °F.

*What if several clear values appear?*
The best one gets the entry, unless the field is `multivalued`, in which case each one does.

*Is a heart rate of 150 bpm flagged?*
Not by the defaults, which apply when the schema has no `range`. They are sanity bounds, not normal ranges. Heart rate runs from 20 to 300 bpm, systolic BP from 40 to 300 mmHg, diastolic BP from 20 to 200 mmHg and SpO2 from 40 to 100%.

*What happens to a recorded height of 1.75 cm?*
It falls below the default height bounds of 20 to 275 cm. An out-of-range value is almost certainly a unit or transcription error, so it is flagged and kept, not dropped.

*Which other patient measures have defaults?*
Age is bounded at 0 to 130 years and weight at 0.3 to 700 kg.